A freelance marketer setting up posts for a landscaping client assumes that typing "Instagram" into the request is enough to tell HubSpot where a post should go. It isn't.

According to the HubSpot staging reference in the canva-creator skill of Anthropic's small-business plugin, the `channelId` field on a social post takes the HubSpot Social account ID, not the name of the platform. To find it, the reference lists the connected accounts:

```
GET /marketing/v3/social/channels
```

Each account has a `type`, with the values `INSTAGRAM`, `FACEBOOK`, `TWITTER` and `LINKEDIN`. The step is to match on `type` and take that account's `id` field. For the landscaping client's Instagram posts, that means finding the entry whose `type` is `INSTAGRAM` and placing its `id` in `channelId` when calling `POST /marketing/v3/social/posts`.